Linked our Claude organization to a partner product. Where do I change the spend cap or disconnect?

Both are handled on the Linked platforms page in the Claude Console. Linked billing, the beta feature through which Anthropic bills your Claude Platform organization for Claude usage inside a partner's product, lets you set an optional monthly spend limit when you approve the link. That first choice isn't final: the Linked platforms page lets you change the limit afterward, and you can unlink there at any time. The link is created from the partner's product, but adjusting or removing it happens in the Claude Console.